The member sign-out call, `POST /v1/organizations/users/{user_id}/sign_out` (beta, Admin API, Claude Enterprise), can miss a sign-in that had already started. Such a sign-in may finish while the request runs or up to 5 minutes later. Check the audit log export or the Activity Feed, and repeat the request if either shows the person signing in after it. Sign-ins to apps such as Claude Code are not recorded in those places, so when the person was signing in to one, wait 5 minutes and send the request again.